**How long should I wait before reporting that "Encryption keys" isn't showing?**

*Hi all! I'm setting up Enterprise Frontier Safeguards for our customers. Access came through this morning, but the Claude Console shows no **Encryption keys** control. Should I file a ticket now or give it time?*

Do two checks yourself first. Confirm that you have the Organization Admin role, and confirm that **Organization** is selected on the **Data retention** page.

If both are in order, the threshold for escalating is one day. When **Encryption keys** is still missing a day after you got access to Enterprise Frontier Safeguards (EFS), ask your Anthropic account team or contact support. Since your access arrived this morning, you haven't reached that point yet.